**Q: The living documents in the scientific-problem-selection meta-framework are listed with the same monthly update instruction, right?**

No, only one of the four carries that instruction. Skill 9, the meta-framework in Anthropic's bio-research plugin (knowledge-work-plugins repository), uses the term living documents for files kept in ongoing use after planning ends, and its deliverable list gives each one a different cue:

- `Decision_Tree.pdf`: update monthly.
- `Risk_Matrix.xlsx`: update quarterly.
- `Adversity_Playbook.pdf`: consult in a crisis.
- `Parameter_Strategy.pdf`: revisit if stuck.

Two of these cues are calendar intervals, for the decision tree and the risk matrix. The other two are tied to situations, namely a crisis and being stuck.